**How often does redeeming a fallback credit token actually fail? Wondering if handling rejection is worth the extra code.**

Failure is the less common outcome: most retries redeem the token on the first attempt. Fallback credit is the Claude Platform beta (header `fallback-credit-2026-07-01`) where a refusal's credit token gets your retry on another model billed at cache read prices.

Rejection is still worth handling, because the Claude API can answer such a retry with a 400 error, and your user has no answer yet at that point. Respond by sending a simpler retry. A rejected continuation of the partial response becomes the original request with the token, and a rejection of that becomes the original request without one. Omit the tokenless step if server tools already ran, since it would run them again.